A bookkeeping startup runs its month-end agent in its own container. The developer plans two small scripts: one to copy the agent's skills and saved notes into the container at the start, another to upload edited notes at the end. She also assumes that, since the container is hers, the stored copy of those notes lives with her.

Claude Managed Agents handles this differently. With a self-hosted sandbox, meaning an environment whose `config.type` is `"self_hosted"`, Anthropic stores the agent's skills and the contents of any attached memory stores. Both are copied into her sandbox for the session. When the agent changes memory during the session, those changes sync back.

So the files she sees in the container are session copies, and her architecture notes should show skills and memory as stored by Anthropic even though tools execute on her infrastructure.